**Questions and Answers: Checking Medical Research Claims with Scholar Gateway in Claude**

*I follow developments in one area of pharmaceuticals. Is there a Claude connector for that?*

Yes. Scholar Gateway by Wiley (Beta) is a connector, an integration that links Claude to an outside service, and it is commonly used to get information on the latest research in a given field of medicine or pharmaceuticals.

*How large is the literature behind it?*

Over 3 million peer-reviewed journal articles are available. The collection is not fixed, since new articles, databases and collections are added continually.

*How can I tell whether an answer is supported by real papers?*

Scholar Gateway (Beta) enables responses grounded in peer-reviewed sources. They carry verifiable citations, DOI links (links built on an article's digital object identifier) and complete source metadata. If an answer makes a claim about a class of drugs, you can follow the DOI link to the cited article and compare the claim with what was published. That check lets you confirm that AI-assisted research meets professional research standards.

*How does this differ from an answer based on general AI knowledge?*

The connector searches current literature from Wiley journals and research databases and delivers evidence-backed answers from what it finds.

*Will it surface papers from every publisher in my field?*

No. During the Beta, Scholar Gateway gives access only to Wiley content. More publisher sources have been announced for later.